MCP tunnels and Managed Agents webhooks are both exceptions on Claude Models on Google Cloud (Anthropic managed), but of different kinds. Tunnels are not supported. Webhooks are unconfirmed, which means they haven't been verified either way. For an unconfirmed feature, check its documentation page first; when no such page exists, or the page doesn't name this platform, test the feature before building on it.